**Cases where a listener needs no AI call**

If the goal is to catch every email from a particular person, to match an exact sender or recipient, or to run a basic pattern match on a field, such as mail "from specific domain", then an AI call is not the recommended tool. Listeners in Anthropic's email-agent demo, which are TypeScript files that respond to email events, should handle these with plain checks. The listener-creator skill in the claude-agent-sdk-demos repository calls this approach simple filtering and sets it apart from AI analysis through `context.callAgent()`.